**An admin changed a security setting on one org's settings page. Is that org's entry in the Compliance API Activity Feed a copy?**

In that case it is the original. When a setting is changed from a particular organization's settings page, that organization holds the original activity and gets no copy.

Otherwise, the Activity Feed hands a copy of a security setting change to each linked organization that the setting applies to. Four types are covered:

- `org_sso_toggled`
- `org_domain_sso_enforcement_updated`
- `org_connector_domain_guard_updated`
- `org_compliance_api_settings_updated`

Note the difference from sign-ins, which are copied according to a member's organizations. For these four types, what counts is the reach of the setting itself. Setting changes outside this list are not copied to linked organizations.